One beta string covers both ways of writing a server-side refusal fallback on the Claude API, and that string is `server-side-fallback-2026-07-01`. It works when `fallbacks` is an array of models and when it is the scalar `"default"`. The earlier `server-side-fallback-2026-06-01` works with the array alone. Dates other than these two after the `server-side-fallback-` prefix produce a 400. This TypeScript request uses the scalar form:

```typescript
const response = await client.beta.messages.create({
  model: "claude-fable-5-2",
  max_tokens: 16000,
  betas: ["server-side-fallback-2026-07-01"],
  fallbacks: "default",
  messages: [{ role: "user", content: "Explain this stack trace." }],
});
```